**Running a noisy skill off to the side**

Graham wrote a skill that audits the dependencies of his e-commerce project. He would like that job handed to a helper instead of running in the main conversation, and lately he has been opening a second terminal just for audits.

Claude Code 2.1.0, released January 7, 2026, added two relevant options in skill frontmatter, the block of settings at the top of a skill file. The first, `context: fork`, runs skills and slash commands in a forked sub-agent context, meaning a sub-agent's context branched off from the main one. The second, the `agent` field, specifies the agent type for execution.

Graham adds this line to the audit skill's frontmatter:

```yaml
context: fork
```

If he wants a particular kind of agent to do the audit, he also fills in the `agent` field with that agent type.